**How to check computer toolset inputs against their limits in the Claude Messages API**

The input objects of the Claude Messages API's `computer` toolset have stated types and bounds. These steps cover three actions: `key`, `hold_key` and `left_click_drag`.

1. **For `key`, check `text` and `repeat`.** `ComputerKeyInput` needs a `text` string, the key or key combination to press. The `repeat` field, the number of times to repeat the press, may be absent or null. Its default is 1, its minimum is 1 and its maximum is 100.

2. **Compare key names without regard to case.** Names in `key` are case-insensitive, so "return" and "Return" mean the same key. Supported common names include "Return", "Tab", "Escape", "Delete" and "BackSpace", the directions "Up", "Down", "Left" and "Right", and "Home", "End", "Page_Up" and "Page_Down". The last two are written with an underscore.

3. **For `hold_key`, check `duration`.** `ComputerHoldKeyInput` has two fields: `text`, the key or combination to hold, and `duration`, a number expressed in seconds that cannot exceed 300.

4. **For `left_click_drag`, count the array items.** `ComputerLeftClickDragInput` drags the cursor from `start_coordinate` to `coordinate`. Both arrays hold exactly two numbers: x in pixels from the left edge, then y in pixels from the top edge.

These inputs are within the limits, one for each action in the order above:

```json
{"text": "Page_Down", "repeat": 100}
```

```json
{"text": "Down", "duration": 300}
```

```json
{"start_coordinate": [10, 10], "coordinate": [250, 120]}
```

A `repeat` of 0 or 101, a `duration` of 301, or a coordinate with three numbers falls outside the schema.